**Q: New to Claude Code. What's the right order for setting up language server support so Claude sees type errors?**

The feature you want is a code intelligence plugin, which connects Claude Code to a language server for one language. Setup has three steps, done in this order:

1. Install the language server binary on your machine, for example `typescript-language-server` for TypeScript.
2. Install the matching plugin from Anthropic's official plugin marketplace, for example `typescript-lsp`.
3. Confirm that the server starts, by asking Claude to introduce a type error in a file of that language, fix it, and checking for a diagnostics line.

Do this in a terminal session, because Claude Code doesn't start plugin language servers in cloud sessions.